The deliberate-or-accidental label on a history edit determines its fix in a Claude API application that relies on preserved thinking, where rewriting earlier turns invalidates later `thinking` blocks. Accidental edits, such as a timestamp nobody needed in the system prompt or a plugin landing inline on request 2, are removed outright. Deliberate edits, such as a compaction the product relies on or a user-invoked reset that starts a new conversation, are replaced by their append-only form. Where no such form exists yet, the edit is measured and decided.